# Async tools and the Message Batches API

Async tools, a Claude Messages API feature, are not available in requests sent through the Message Batches API, which processes groups of Messages requests asynchronously. Two elements of Async tools are affected: `status` on a `tool_result` block, and the `wait_20261101` tool. Including either one in a batch request returns a validation error.